# How to lay the groundwork for an earnings preview

The `earnings-preview` skill in Anthropic's anthropics/financial-services repository has five steps: gathering context, building a key metrics framework, scenario analysis, a catalyst checklist and the output. This how-to covers the context step and the financial half of the metrics step, both done before a company reports its quarter.

**Fix the subject.** Identify the company and the quarter that it is about to report.

**Pull consensus estimates.** The skill tells Claude to use web search to find the published consensus for revenue, EPS (earnings per share) and key segment metrics. Always note the source and date of each estimate, because consensus estimates change.

**Find the date and time.** Establish when the company reports, including whether the release comes pre-market or after-hours.

**Review the last call.** Go through the prior quarter's earnings call for any guidance or commentary.

**Consider the whisper number.** According to the skill, "whisper numbers" from buy-side surveys are often more relevant than published consensus.

**Build the financial side of the "what to watch" framework.** The framework is specific to the company, and its financial metrics are these:

- Revenue against consensus, both in total and by segment
- EPS against consensus
- Gross, operating and net margins, with the question of whether they are expanding or contracting
- Free cash flow
- Forward guidance against consensus

Three of those five items are measured against consensus, so they draw on the dated estimates collected earlier. Sector-specific operational metrics fill out the rest of the framework before the workflow moves on to scenario analysis.